**Q: Enterprise is the bigger plan, so a Claude Enterprise org gets every Admin API endpoint that Claude Console has, plus extras. Right?**

No, Claude Enterprise does not get a superset. The Admin API gives Claude Console (Claude Platform) and Claude Enterprise (claude.ai) organizations different subsets of its endpoints, and some belong to Claude Console alone. The endpoints for workspaces, API keys and rate limits are available to Claude Console organizations and are not available to Claude Enterprise organizations.

Some endpoints do overlap. The IP allowlist endpoints are available to both organization types, and they are in beta for both. Members and invites are also common to the two. If your tooling manages workspaces, API keys or rate limits, run it against a Claude Console organization with that organization's Admin API key.